**Finding a Claude Code command without remembering its full name**

To see which commands you can run in a Claude Code session, or to locate one whose exact name you have forgotten, begin your message with a slash. That single character brings up a list, and adding letters after it makes Claude Code filter the entries keystroke by keystroke. This filtered list is the `/` command menu. It leaves out most commands that aren't available to you, along with a few that are hidden by design until their full name is typed.